**Q: How do I make a Claude Managed Agent check with me before it runs a command or posts somewhere?**

Use the permission policy `always_ask`. Anthropic's launch-your-agent skill gives this as the mechanism: set it on `bash` for commands, or on the relevant `mcp_toolset` for actions that go through a connected MCP server. MCP already defaults to ask. The policy comes with a requirement, which is that you need an interface that surfaces the confirmations. When a founder makes this request during the skill's interview question on boundaries, the skill treats it as hardening and records the mechanism under Next directions, its plan for later versions, so the founder can apply it after the session.